**A score moved from 0.62 to 0.55**

Whether that drop is an improvement depends on the metric, and a reader of a hand-written `claude-api` skill eval or hillclimb page shouldn't have to work it out from the numbers. Any such page that shows a score spells out both the quantity being measured and the direction that counts as better. The place for this is the description at the top of the page, where the page says what it is.